To fetch a Claude Enterprise tenant's RBAC (role-based access control) Groups from a shell, store the API key in `ANTHROPIC_API_KEY` and run this curl command against the Claude API:

```bash
curl https://api.anthropic.com/v1/organizations/rbac_groups -H 'anthropic-version: 2026-10-21' -H "Authorization: Bearer $ANTHROPIC_API_KEY"
```

The request authenticates by placing the key after the word `Bearer` in the `Authorization` header. What it calls is List RBAC Groups, `GET /v1/organizations/rbac_groups`, a beta organization endpoint whose availability is limited to Claude Enterprise organizations.